Last week the operator of a language-school platform narrowed web access on its self-hosted Claude Managed Agents server, using `web_tools.allowed_domains` to list a few dictionary and grammar sites. A vocabulary-quiz agent created months earlier still names a song-lyrics site among its own domains, and a teacher wants to use it tomorrow.

That agent now conflicts with the server-wide limit and has to be updated before anyone starts sessions with it. Removing the lyrics domain from the agent resolves the conflict. Alternatively, the operator can add the domain to the server's allowed list and apply the change.

The same rule shows up when agents are saved. The server refuses to save an agent that conflicts with its web tool limits, such as one that lists a domain the server doesn't allow. Those limits come from `web_tools.allowed_domains`, `web_tools.blocked_domains` and `web_tools.max_content_tokens`.